`enableWorkflows: true` turns on dynamic workflows for you in Claude Code, but it ranks below the controls that turn them off. The `disableWorkflows` setting and your organization's workflows policy both take precedence over it. As long as any settings source turns workflows off, they stay off, and a `true` value in your own settings file does not change that.